A learner who wants both the competencies for collaborating with AI and the key technical and practical concepts can find them in one place. Delegation, Description, Discernment, and Diligence, the four core competencies called the 4Ds, are each covered alongside those concepts in the Claude Academy course named "AI Fluency: Framework & Foundations".